"I already have a class for a pickup location. What turns it into something Claude can fill in?" The question comes from a developer of a PHP laundry pickup service, who is tired of copying values from decoded arrays into objects by hand.

With structured outputs on Claude Platform, a class can define the JSON schema for Claude's reply. The Claude PHP SDK asks two things of such a model class: it implements the interface `Anthropic\Lib\Contracts\StructuredOutputModel`, and it uses the trait `Anthropic\Lib\Concerns\StructuredOutputModelTrait`.

```php
use Anthropic\Lib\Concerns\StructuredOutputModelTrait;
use Anthropic\Lib\Contracts\StructuredOutputModel;

class Address implements StructuredOutputModel
{
    use StructuredOutputModelTrait;

    public string $street;
}
```

The SDK reads the native PHP 8 property types, so `string $street` becomes a JSON Schema `"string"`. Because it is not nullable, the field is required. A property typed as another class implementing `StructuredOutputModel` becomes a nested object.